A developer revives an old language-practice chat widget that displays Claude's reply as it is written. The legacy code overwrites the chat bubble with each arriving chunk. Pointed at Claude API version `2023-06-01`, the bubble flickers one word at a time and ends up showing only the last piece.

The Claude API streams through server-sent events (SSE), and version `2023-06-01` introduced a new SSE format with incremental completions. Earlier, each event repeated everything so far; now each carries only the new text:

```
Cumulative (before): " Hello", " Hello my", " Hello my name"
Incremental (2023-06-01): " Hello", " my", " name"
```

Overwriting worked for cumulative chunks because the latest one held the whole reply. With incremental chunks, the widget has to append each piece to the text already shown. Joining `" Hello"`, `" my"`, and `" name"` in order produces `" Hello my name"`.